"Where did this come from, and what am I not being shown?" A supervising partner asks both questions of every summary that reaches his desk. An associate has proposed using an AI tool to answer factual questions about a matter, and the partner wants to know whether he could trace its answers.

The Claude Marketplace listing for the Mary plugin, which works with the fact record of a matter from within Claude, makes a claim on both points. In its words, "Every answer comes from your documents with the source cited, including what was left out, and why."

By that account, the material for an answer is the user's own documents, and the citation shows the partner where to look. The answer also reports what was omitted and gives the reason for the omission. This is the listing's own description of how Mary answers.